**When the plugin validator has nothing to read**

Validation of a Claude Code plugin or marketplace needs a manifest inside `.claude-plugin/`, so the path to pass is the root directory that contains that folder. Give `claude plugin validate` a nonexistent path, or one without a manifest, and you see `File not found: <path>`. Give it a directory lacking a `.claude-plugin/` manifest, and it reports `No manifest found in directory. Expected .claude-plugin/marketplace.json or .claude-plugin/plugin.json`. Either switch to the correct root or write the missing manifest.